An IT consultancy is building one upload-screening server to offer to several clients whose staff work in claude.ai. Before writing a rollout plan, the lead developer wants to know which clients can connect their members' file uploads to it.

The feature involved is the file check, part of Inference hooks. It lets an organization's AI security server allow or deny files that members upload on claude.ai. Availability is limited in two ways. File checks are in beta for Claude Enterprise organizations, and some of those organizations can't use them. An organization on a HIPAA-ready Enterprise plan is one example of that second group.

The developer therefore sorts clients by plan. Claude Enterprise clients are candidates for the beta, any on a HIPAA-ready Enterprise plan come off the list, and the rest still need individual confirmation because the HIPAA-ready plan is only one example of an exclusion.